Strict regional data residency requirements, a need for Google Cloud to be the data processor, or a wish for native Google Cloud integrations such as Model Armor or Agent Engine each point to the same option for using Claude on Google Cloud. Of the two paths, Anthropic managed and Google managed, Anthropic's October 22, 2026 guidance says the best choice in these cases is still Claude Models on Google Cloud (Google managed).